**Test plan for an agent loop ported to the computer toolset**

*Scope.* A Python desktop agent is leaving the earlier `computer_20251124` tool for the computer toolset (`computer_toolset_20260801`) so that it can run on Claude Opus 5.5 through the Claude API. This is a breaking change with two parts: the request changes, and so does the agent loop, the code that executes Claude's actions and returns results. These tests target the loop.

*Test 1: dispatch reads the right field.* The earlier tool carried the action in `input.action`. A toolset call names the member tool (the individual action) in the `tool_use` block's `name` and adds `"toolset_name": "computer"`. Feed the loop a block named `left_click` and confirm that the click handler runs without consulting `input.action`.

*Test 2: one result per call.* Toolset turns often contain several calls. Supply a turn of `left_click`, `type` and `screenshot`, then check the results in the next `user` message:

```python
def check_results(calls, results):
    assert len(results) == len(calls)
    assert all(r["toolset_name"] == "computer" for r in results)
```

Here `calls` holds the turn's `tool_use` blocks and `results` holds the `tool_result` blocks. The second assertion confirms that every result echoes the toolset name.

*Test 3: images where they are needed.* Results for `screenshot` and `zoom` must include an image. For the remaining members, accept a plain `OK`.

*Test 4: live run.* Run the ported code against Claude Opus 5 first. That model accepts both forms, so the same task can run under the old declaration and then the new one, in separate requests, before the switch to Claude Opus 5.5.